A developer who sees `global.anthropic.claude-fable-5-2` in a configuration is looking at the Amazon Bedrock (bedrock-runtime) ID for Claude Fable 5.2. Bedrock alone uses that prefixed form. Moving the same workload to Claude Platform on AWS, Microsoft Foundry, the Claude API, or Claude Models on Google Cloud (whether Google managed or Anthropic managed) means switching to the shorter string `claude-fable-5-2`, which names the same Anthropic model on those five platforms.